The `earnings-preview-single` skill in the S&P Global plugin, which writes single-company earnings previews, allows exactly two data sources and labels the restriction "ZERO EXCEPTIONS". One is the Kensho Grounding MCP, used through `search`. The other is the S&P Global MCP, known as `kfinance`. Each piece of information in the report has to trace back to a `kfinance` function call or a Kensho `search` call, and anything that cannot be sourced that way must be left out.